Someone who wants a hard mathematics problem attacked directly in their own Claude Code session, without work being farmed out to sub-agents over rounds, can use `/math-proof:solo`. That command runs the solo skill of the math-proof plugin from Anthropic's anthropics/claude-plugins-official repository. The method it prescribes is staged reasoning, a notes file that receives every settled step, and a final `proof.md` that stands on its own.